A support engineer has copied one channel's ID out of Slack and needs a yes-or-no answer: is this channel already set up for Claude? Paging through every channel is unnecessary. List Slack Channels, a Claude Tag endpoint in Anthropic's beta API, normally lists the set-up channels of one Slack workspace:

```
GET /v1/organizations/claude_tag/slack_channels
```

Passing `slack_channel_id` as well turns the list into a lookup of a single channel by its Slack identifiers. The response's `data` then contains that channel when it is set up, and is empty when it is not. In this mode the endpoint ignores `limit` and `page`, so the engineer gains nothing by sending them.